# Troubleshooting: `scheduled_review.py` exits non-zero

This entry covers the Claude Cookbook's scheduled repository reviewer, a Python Claude Agent SDK script that performs a cold baseline review first and then resumes the session recorded in `.last_review_session`. Find the marker line in the output and match it below.

**Exit 1, `error_max_budget_usd` on the first run.** The cold review did not fit its spending cap. Raise `FIRST_RUN_BUDGET_USD` before you schedule anything. A cold run that cannot finish within budget never establishes a baseline, and each scheduled cycle would fail the same way.

**Exit 1, `REVIEW-RUN-INCOMPLETE` with a bound named.** The run ended on a terminal error result. A run forced to `max_turns=1` prints a line that begins:

```
REVIEW-RUN-INCOMPLETE stage=cold subtype=error_max_turns reason=max_turns
```

`subtype` names what ended the run. A bounds failure keeps the session file, and the fix is a configuration change.

**The line shows `cost_usd=0.0000`.** After a session crash this figure means that the cost is unknown. It does not mean the run was free.

**Exit 1, `subtype=error_max_structured_output_retries`.** Either the reply failed schema validation repeatedly, or a model fallback retracted a completed reply with no retry left to replace it. The session is not at fault in either case, so its file is kept.

**Exit 1, `SESSION-STATE-NOT-SAVED`.** The review finished, but its state could not be written, most often because the disk is full or read-only. The findings printed above the marker are valid, so repair the disk and do not rerun the review. The line that follows predicts the next cycle: `SESSION-FILE-CLEARED` means a cold rebuild, and `SESSION-FILE-STALE` means a resume of the previous session.

**Exit 2, `REVIEW-RUN-INCOMPLETE stage=usage`.** The invocation is wrong, for example a missing repository argument. Correct the crontab entry.